**First MCP server, be gentle. There's a server instructions field I left blank. Does Claude Code care about it?**

It's worth filling in, especially with tool search enabled. Tool search is the Claude Code feature that defers MCP (Model Context Protocol) tool definitions, loading only tool names and server instructions at session start. Your instructions help Claude work out when to go searching for your tools, much as skills do.

Write clear, descriptive text that covers three points:

* the category of tasks your tools handle
* the situations in which Claude should search for them
* the key capabilities of your server

Claude Code cuts server instructions at 4,096 characters by default, so put what matters most early.